When a pitch book needs a one-page profile of a company, the Investment Banking plugin for Claude has a listed use that generates it. The Claude marketplace listing demonstrates the request with a placeholder company, "Target Corp", and asks for a single-page strip profile of that company to go in the pitch book. The label given to this use is Strip Profile.